Not every Anthropic access program can run alongside Enterprise Frontier Safeguards (EFS), which is in beta. For that reason, a company lets Anthropic support or its Anthropic account team know which programs are in use in its organizations. One pairing is confirmed as allowed: EFS can be combined with the Cyber Verification Program.